In the Claude API, `cache_control: {"type": "ephemeral"}` marks a prompt caching breakpoint. Added to the last tool in the `tools` array, next to `name`, `description` and `input_schema`, it caches the whole tool-definitions prefix, starting at the first tool and ending at the marked one. Here the marker sits on the only, and therefore last, tool:

```json
{
  "tools": [
    {
      "name": "get_time",
      "description": "Get the current time in a given time zone",
      "input_schema": {
        "type": "object",
        "properties": {
          "timezone": { "type": "string" }
        },
        "required": ["timezone"]
      },
      "cache_control": { "type": "ephemeral" }
    }
  ]
}
```